**Briefing: the "Claude Code Live" webinar**

"Claude Code Live: Origin story, live demos, & best practices" is a technical webinar from Anthropic, offered on demand. In it the creators of Claude Code speak directly about how the product came to be, giving a behind-the-scenes account of its development journey and of the challenges they overcame along the way.

Anthropic's page for the webinar introduces Claude Code as Anthropic's first AI agent. That description is the company's own, and it frames the session as a look inside the making of that first agent.

Three featured speakers are listed for the session. Cat Wu appears as Head of Product for Claude Code at Anthropic, Boris Cherny as Head of Claude Code at Anthropic, and Cal Rueb as a Member of Technical Staff at Anthropic.

The stated learning goals fall into three parts. The first is historical: the origin story of Claude Code and the development process behind it. The second is practical: best practices for integrating Claude Code into development workflows that already exist. The third is a live demonstration that shows Claude Code working with real-world codebases. Together these match the three elements named in the webinar's title, which are the origin story, the live demos and the best practices.